**Memory documents**

A memory document is what a file becomes when a Claude Managed Agent writes it to the mount of a memory store, the directory under `/mnt/memory/` where the store appears in the agent's environment. Everything the agent writes there is a regular memory document, and the developer's application can read it, edit it, or delete it through the API. Memory stores are part of the Claude Managed Agents public beta, so the API may change before general availability.